**`AsyncStreamResponse.Handler` (Anthropic Java SDK)**

`AsyncStreamResponse.Handler` lets an asynchronous Claude API stream in the Anthropic Java SDK report errors and completion as well as chunks. Pass one to `subscribe()` and override two methods. `onNext(RawMessageStreamEvent chunk)` receives each chunk. `onComplete(Optional<Throwable> error)` reports the ending: a present `error` means that the stream failed, while an empty `Optional` means that no more chunks remain. The example uses an `AnthropicClient` named `client`, a `MessageCreateParams` named `params`, and JDK 25's `IO.println`.

```java
client.async().messages().createStreaming(params).subscribe(new AsyncStreamResponse.Handler<>() {
    @Override
    public void onNext(RawMessageStreamEvent chunk) {
        IO.println(chunk);
    }

    @Override
    public void onComplete(Optional<Throwable> error) {
        if (error.isPresent()) {
            IO.println("Something went wrong!");
            throw new RuntimeException(error.get());
        } else {
            IO.println("No more chunks!");
        }
    }
});
```